An epidemiologist building a study cohort wants every clinical concept that fits a rule she has written, and she does not want to collect them one search at a time. If her concepts come from SNOMED CT, the clinical terminology owned by SNOMED International, the SNOMED CT Terminology connector for Claude has a feature for this. It can expand value sets using Expression Constraint Language, abbreviated ECL. A value set is a defined group of concepts, and expanding it means producing its members. She states the rule in ECL, and Claude can run the expansion through the connector, which reaches SNOMED CT by way of SNOMED International's terminology server.